The session join pattern is an example in the Video SDK React Native skill of the Zoom plugin, a partner-built Claude plugin kept in the anthropics/knowledge-work-plugins GitHub repository. It describes joining a Zoom Video SDK session as four steps in order. First, the backend signs a Video SDK JWT, the token used to join. Second, the app builds the join config. Third, the app calls `joinSession`. Fourth, event callbacks drive the state of the UI.